Integration tests for a birdwatching app's species-note generator needed to check the HTTP status and headers of a Claude call. The usual method returned only the finished Java object, so the developer repeated each request with a command-line tool just to see them.

The second request is unnecessary. In the Anthropic Java SDK, prefixing any HTTP method call with `withRawResponse()` gives access to the status code, the headers and the raw body. The call returns an `HttpResponseFor<Message>`, and `parse()` still deserializes it into the typed `Message`:

```java
MessageCreateParams params = MessageCreateParams.builder()
    .maxTokens(1024L)
    .addUserMessage("Describe a kingfisher in two sentences")
    .model(Model.CLAUDE_OPUS_5_6)
    .build();

HttpResponseFor<Message> message = client.messages().withRawResponse().create(params);

int statusCode = message.statusCode();
Headers headers = message.headers();
Message parsedMessage = message.parse();
```

`HttpResponseFor` and `Headers` are imported from `com.anthropic.core.http`, and `client` is an `AnthropicClient`.